Elena, an instructional designer, is bundling a large set of course reference files into a Claude plugin, and she already follows many plugin marketplaces, the sources she adds plugins from. Before uploading, she wants to know how much room she has.

In chat and Cowork, these limits apply:

- She can add up to 25 marketplaces herself, counted for her account in each organization.
- Each plugin can contain up to 5,000 files and 200 MB.
- The largest file that **Upload plugin** accepts is also 200 MB.

Her bundle of 6,000 files is over the file count and needs trimming or splitting before it suits chat and Cowork. In Claude Code no account limits apply, because installs there are per machine.